**Evidence left behind by an agent**

When a Claude agent edits a repository or changes data, the proof of success lies in the files, rows and values it leaves. An eval can gather that proof programmatically by running the task in a throwaway workspace and inspecting the result. It confirms that the tests pass and the diff applies cleanly, finds the expected artifacts, verifies that off-limits areas are untouched, and compares the numbers of steps and tool calls with their budget. Scoring this way, in place of reading the transcript, is grading the end state.